**Review status and feedback in the Claude directory submission portal**

The Claude directory submission portal gives developers review status and feedback on each plugin they submit to the Claude directory. It shows three things: where the plugin is in the review process, the results from the safety scan, and recommended changes. The safety scan is the one run on each submission as soon as it is submitted. Anthropic announced the portal on September 25, 2026.